Serving a large language model and optimizing inference throughput are handled by different tools in AMD Skills, a plugin of AMD's verified Agent Skills in the Claude marketplace. When the goal is to optimize inference throughput, the tool is Hyperloom. For the job of serving LLMs on AMD Instinct GPUs, the plugin turns to vLLM.